**`API_TIMEOUT_MS` and non-streaming attempts**

`API_TIMEOUT_MS` sets the request timeout of a non-streaming attempt in Claude Code when you give it a positive value in milliseconds. Without a positive value, that timeout is 300 seconds in a local session. The variable is only one of two limits. Where the body idle timeout runs, it ends the attempt by default after 5 to 6 minutes without a response, however high `API_TIMEOUT_MS` is. Whichever limit is reached first ends the attempt.